Break down the routing accuracy of a Claude-powered support system by customer group, and the figures should sit within 2–3 percent of each other. This is checked repeatedly, not once: routing decisions are audited on a regular basis to find potential bias across different demographics. The fairness criterion that these audits serve is known as bias mitigation.